Yuki keeps her dotfiles in a git repository rooted at her home folder and wants Claude Code to review a change. `claude ultrareview` exits with code 1 and `Error: Workspace not trusted. <folder> is your home directory`. Her instinct is to run `claude` there first and accept the trust dialog.

That won't help, because trust for the home directory is never saved. One option is to run `claude ultrareview` from a project directory instead, after running `claude` there once to accept the dialog. The other is to trust the folder for one run:

```bash
claude ultrareview --trust-workspace
```

Yuki should use that flag only for code she trusts, since git and Claude Code can then run programs named in the folder's git configuration and project settings. It requires v2.1.309 or later.